A chess coaching startup follows a setup note borrowed from a friend whose company uses Claude Platform on AWS. The note says to choose the bucket twice. The startup is on Claude Platform and wonders whether that applies.

In Enterprise Frontier Safeguards (EFS, in beta), a workspace's **Data retention** page in the Claude Console has two separate settings: **Sealed Safety Data storage** and **Safety Case and Transcript storage**. On Claude Platform on AWS, you select your customer-owned bucket under both, which explains the friend's note.

On Claude Platform, the second setting is optional, and the bucket can be selected there if it can receive Transcripts and Safety Cases. Leaving it empty has a consequence. With no bucket under it, the startup's team gets Safety Cases only if its organization has access to the Safety Cases API.